A chief financial officer questions why the security team wants faster detection for AI agents when the company already funds a program for threats from its own staff. The security lead needs a number to explain the gap. Jason Clinton, Anthropic's Deputy CISO, cites one in his CISO guide to agentic AI: Ponemon Institute's 2026 Cost of Insider Risks report found that organizations took an average of 67 days to contain an insider incident, even after years of investment in dedicated insider risk programs. Clinton treats a misaligned agent as indistinguishable from an insider attack, and he argues that at agent execution speeds, responses measured in days are too long. He goes further, writing that "67 days is the wrong unit of measurement entirely."